To keep one clinical trial protocol from being confused with another, its title needs to differ enough from other protocol titles, be easy to remember, and be something administrative support staff can recognize. The writer aims for brevity combined with specificity and neutrality. A study that is known by an abbreviation or other short title can list it on the title page and then use it throughout in place of the full title. This advice comes from the template bundled with the clinical-trial-protocol skill in Anthropic's anthropics/healthcare repository, `assets/FDA-Clinical-Protocol-Template.md`.